`virtual-assistant` and `liveSDK` are older names that still appear in the official sample repositories for Zoom Virtual Agent, according to the version drift notes in the virtual-agent skill of the Zoom plugin for Claude. Zoom documentation now uses "Virtual Agent" naming. The skill warns that the leftover names in the samples can mislead both search and code mapping.